**HR plugin categories with no included server**

The HR plugin in Anthropic's knowledge-work-plugins repository ships without a pre-configured MCP (Model Context Protocol) server for three of its seven connector categories: ATS (applicant tracking system), HRIS (human resources information system) and compensation data. For each of these, the plugin's connector table leaves the "Included servers" column empty and names products only under "Other options". Its calendar, chat, email and knowledge base categories do have included servers.